The batch API endpoints of the Claude API accept requests written in the batch request format. Using them takes two stages. The client submits its requests in that format, and it then polls, meaning that it checks back with the API, to get the results. Endpoints, request format and polling are all described in the Batch Processing guide at `https://platform.claude.com/docs/en/build-with-claude/batch-processing.md`.